The `matter-workspace` skill in claude-for-legal's corporate-legal plugin starts with a configuration check. Claude is told to read this file and confirm that its `## Matter workspaces` part is populated:

```
~/.claude/plugins/config/claude-for-legal/corporate-legal/CLAUDE.md
```

If `Enabled` shows `✗`, Claude is to explain that workspaces are off and not raise an error, because the disabled state is the expected one for in-house users. A user who actually works across multiple clients is pointed to `/corporate-legal:cold-start-interview --redo` and asked to select a private-practice setting.